Two moments in a Claude application with Model Context Protocol (MCP) tools require contact with the MCP server. One is gathering the list of tools that will be sent to Claude. The other is running a tool after Claude has asked for it. In the Claude Academy course "Introduction to Model Context Protocol", the command-line (CLI) code handles both moments with the same component: the MCP client.